Eleven out of 148 attempts stopped at the output cap when Anthropic ran Claude Opus 4.7 on Terminal-Bench 3 with effort set to `high`. Its spending fell in the range of $8 to $15 per task, calculated at list prices and assuming the 5-minute cache lifetime. Two other models tested on Claude Managed Agents shared that cost range: Claude Opus 4.8 and Claude Opus 5.